Nearly three months after linking Claude to an inventory server, a small retailer's part-time sysadmin wonders whether the encryption credentials are about to lapse and whether renewing them means downtime or another upload.

In the Anthropic MCP tunnel built by `/create-docker-mcp-tunnel`, from the mcp-tunnels plugin, the server certificate is valid for 90 days. It is signed by a CA (certificate authority) that the command generates and that the user registers in the Claude Console.

To renew, he re-signs with the same CA and replaces `data/tls.crt`. The CA registered in the Console doesn't change. No restart is needed, because mcp-proxy, Anthropic's proxy, polls for the certificate and reloads it. Config changes differ and always need `docker compose restart mcp-proxy`. An expired server certificate shows up as `tls handshake failed ... bad certificate`.